Prefixes on Amazon Bedrock model IDs control routing. In `global.anthropic.claude-opus-5-6`, the `bedrock-runtime` ID for Claude Opus 5.6, the prefix is `global`, which lets AWS route requests worldwide. Holding requests to a single geography takes that geography's prefix instead. Claude Opus 5.6 might not take the prefix an application uses today, so check which prefixes the model accepts before switching.